**Q: Claude API requests have plain strings, nested objects and lists. How does each of those translate to `ant` flags?**

Anthropic's `ant` CLI has a flag style for each shape.

Scalar fields map directly, as in `--name "Research Agent"`.

Structured fields take strict JSON or relaxed YAML, which allows unquoted keys. These two values are equivalent:

```sh
--model '{id: claude-opus-5-6}'
--model '{"id": "claude-opus-5-6"}'
```

Arrays come from repeatable flags. Every use of `--tool`, `--event` or `--message` adds one element, so two `--tool` flags on `ant beta:agents create` (Managed Agents, beta) produce a two-item list.

That appending happens only among flags. If the command also has a stdin body with the same top-level array, the flags replace the body's array entirely.